**"is too old for claude plugin eval" in Claude Code**

This error means the `git` on `PATH` is older than 2.31, so `claude plugin eval` exited with code 1 before running any case. For each run, Claude Code disables git hooks, credential helpers and other programs that a repository's git configuration can start, using environment configuration (`GIT_CONFIG_COUNT`) that older git ignores. The suite stops instead of scoring runs where those programs could execute. Installing git 2.31 or later fixes it. The version check exists from Claude Code v2.1.283.

```text
git 2.30 is too old for claude plugin eval: it ignores the environment configuration (GIT_CONFIG_COUNT, added in git 2.31) that switches off the repository's git hooks and helper programs for the run. Install git 2.31 or newer.
```